When an organization in a Claude for Government tenant doesn't manage its own billing account, tenant administrators have a say over one of its roles. Release 2026.09.29.1 gave them the ability to grant that role and also to remove it, for organizations with this billing arrangement. The role in question is Primary Owner.